Olu, a solutions consultant, is importing material for a client. Some of it is available as a link from which a file can be downloaded, and some of it is a recording identified by its meeting. He suspects that one call will not handle both.

He is right: the Zoom Revenue Accelerator API offers two ways to add a conversation, depending on what identifies the material.

```
POST /zra/conversations                   AddConversationByFileIdOrDownloadUrl
POST /zra/users/{userId}/conversations    addConversationByRecord
```

POST `/zra/conversations` adds a conversation by file ID or download URL. POST `/zra/users/{userId}/conversations` adds one by meeting record URL or meeting UUID, and its path includes a user ID. Both appear in the Revenue Accelerator reference of the Zoom plugin, a partner-built Claude plugin in the anthropics/knowledge-work-plugins repository. Olu sends the downloadable files to the first endpoint and the meeting recordings to the second.